With other webhook providers, a recruiting platform's developer is used to a grace day when old and new keys both appear on each call. He drafts the same leisurely plan for the server that approves recruiters' Claude prompts.

That plan doesn't fit Inference hooks, the Claude Enterprise feature that holds requests for an allow or deny verdict from an AI security server. Clicking **Rotate secret** under **Request signing** is an immediate cutover to a new signing secret, the value his server uses to verify requests. No request is ever signed with both secrets, so there is no overlap period to rely on.

The switch isn't perfectly clean at the receiving end, though. Requests signed with the previous secret can still arrive briefly after rotation. His server has to handle that switchover, so he should keep its copy of the old secret at hand, because it can't be retrieved after rotation.